Tax season has arrived, and a freelance translator's accountant wants proof of each payment for Claude Max. So far the translator has been sending screenshots of his bank statement, which show an amount and little else.

He bought the subscription on the web, so Claude already keeps the invoices for him. For a Pro, Max, or Ultra plan purchased on the web, the steps are:

1. Click your initials or name in the lower left corner and select "Settings" from the menu.
2. Go to Settings > Billing.
3. Find the Invoices section.
4. Click the "View" button next to the invoice you want to open.

These steps do not cover subscriptions started in Claude for iOS or Claude for Android. Receipts for those are managed through the Apple App Store or Google Play account that handles the payment.